Two questions come up when thinking behaves unexpectedly on the Claude API: whether any reasoning happened, and whether the model takes the thinking type that was sent. Answer them in that order. The response settles the first, through any `thinking` blocks among its `content` blocks and the count in `usage.output_tokens_details.thinking_tokens`. The second needs a lookup outside the response. Ask the Models API about the model and read the accepted values in `capabilities.thinking.types`.